decoder.py, tz.py, ordered.py and __init__.py were the toml 0.10.2 files rejected in the stress-test selection of run1-toml, the first dogfood of Anthropic's code-migration-kit-with-claude-code. At 1057 lines, decoder.py was judged "too large for a diff the inspector can hold". The other three were judged "too trivial to indict any rule". The 304-line encoder.py was selected instead.